`capability_access_all` is a blanket capability-access mode that can appear as the `action` of an `organization` grant in the `anthropic_rbac_role_permissions` data source. According to the documentation of the Anthropic Terraform provider (public beta), it grants every product-feature entitlement with one exception, `inference_hooks_inspection`, which a role holds only through its own permission row. The mode does not grant model-access entitlements.